**The clickhouse-best-practices skill**

`clickhouse-best-practices` is a skill inside the ClickHouse Best Practices plugin in Claude's marketplace. Its description says it "MUST" be used when reviewing ClickHouse schemas, queries or configurations, and that it "Contains 31 rules that MUST be checked before providing recommendations." It adds the instruction to always read the relevant rule files and cite specific rules. The figure of 31 comes from the skill's description, whereas the plugin's headline summary gives 28 rules.